**`CallError` and `kind()`: typed checks in place of message text (Rust)**

`CallError` is the error type that a Claude API call returns in the Rust SDK (beta), with variants such as `CallError::Api` and `CallError::Timeout`. An error held by `CallError::Api` also has a `kind()` method, which returns an `ApiErrorKind`. These two typed values are what a program should branch on. The message text of an error can be printed for a person to read, as below, but it should never be the thing that the code matches.

```rust
Err(CallError::Api(error)) if error.kind() == ApiErrorKind::RateLimit => {
    eprintln!("Rate limited: {error}");
}
```